Scopes on an Enterprise Admin API key are organized by API, and each scope names what the key may do there. Four groups belong to the Admin API: user management, project tags, the IP allowlist, and Claude Academy enrollments. The remaining groups cover the Plugins API, the Connectors API, the Claude Tag API, the Claude Code Managed Settings API, the Spend Limits API, the analytics APIs, and the Compliance API. The primary owner is the only role that can choose from this entire list.